A robotics hobbyist gets a single response containing three screen actions: click a field, type text, press a key. The click fails. Should her loop carry on with the other two? Under the `computer_toolset_20260801` toolset of the Claude API, it should not.

The computer-use-best-practices README in anthropics/claude-quickstarts explains that one turn may carry several member calls, each a tool call for a single action. They run sequentially, in block order. After the first failure, the remaining calls are not run. Each is answered with `is_error: true` and the contract's `"Not executed: …"` text. The reason is that every later action assumed the earlier one had worked.

This is the same batching that the demo's `computer_batch` tool provides for its explicit `computer` tool, done natively by the toolset. The demo's `loop.py` shows the handling.